**Q: I tried to permanently delete an object version under `slab/` in our EFS bucket and was denied. So do those versions pile up forever?**

They don't. The denial is by design: in customer-owned storage for Enterprise Frontier Safeguards (EFS, in beta), the setup file's bucket policy denies permanent deletes of object versions under `slab/`. The same policy refuses any request made without TLS.

Cleanup comes from the bucket's lifecycle rules instead. Old versions under `slab/` and `media/` are deleted after 3 days. Separate rules stop incomplete multipart uploads after 7 days and remove leftover delete markers, so those don't accumulate in the Amazon S3 bucket either.